**On-call runbook: sorting web tool symptoms in Claude Managed Agents sessions**

An alert about an agent's web access falls into one of two groups: `web_fetch` reports errors, or `web_search` returns less than expected. Start by deciding which one you have.

*Fetch errors.* Open the `agent.tool_result` event for the call. If `is_error: true` is set and the content names `url_not_allowed`, compare the URL with the tool's own `allowed_domains` or `blocked_domains` list, because a fetch outside that list produces this result. Next, look at the environment. Under `limited` networking, a URL on a host that `allowed_hosts` does not match also gives an error result. Then ask whether the organization has domain restrictions. If it does, the URL and every URL a redirect leads to must be allowed by both the organization's list and the tool's list.

*Thin search results.* Expect no error to read. `web_search` silently omits results outside its domain list. It also leaves out hosts that `allowed_hosts` does not match under `limited` networking, and with organization restrictions set it returns only what both lists allow.

*No page and no search result at all.* In a `limited` environment, check whether `allowed_hosts` lists any host. With none listed, neither tool returns a page or a result.

*Every call to one tool fails while the session carries on.* An admin may have turned web search or web fetch off for the organization at `https://platform.claude.com/settings/capabilities`, the Console's **Capabilities** page. Calls to a tool disabled there come back to the agent as error results, and the session continues.